**How many matches per search term, and with what data**

For a camping gear chatbot, Tomás has five search terms from Claude, already embedded as vectors. He needs a few good matches for each term, together with the product text he stored next to every vector.

The Claude Cookbook's Python tutorial on retrieval-augmented generation (RAG) with Pinecone, published February 18, 2024 for claude-2.1, makes one Pinecone call per keyword:

```python
search_results = index.query(vector=query_embed.embeddings, top_k=3, include_metadata=True)
```

`index` is the connection returned by `pc.Index(index_name)`, and `query_embed` is the keyword's voyage-2 embedding from Voyage AI. Setting `top_k=3` returns the 3 most relevant matches for that keyword; the tutorial's earlier search on the raw question used `top_k=5`. With `include_metadata=True`, each match comes back with its stored metadata, where the tutorial keeps the product description. Tomás needs that description to give Claude something to read.